Every quarter, operations analyst Greg builds a workbook for his youth sports league, then rebuilds the same numbers as slides, then writes a paragraph of highlights.

The Claude app can produce all three from one program data file and one prompt: an .xlsx dashboard, a .pptx presentation and a summary of key findings. Code execution and file creation must be enabled in settings. In Claude Academy's example for a health nonprofit, the Excel file contains these sheets:

- Executive Dashboard, with annual key metrics and top performers
- Program Data, with all source data, frozen headers and filters
- Satisfaction Analysis, by program and quarter
- Learning Outcomes, with pre/post test comparisons and effectiveness scores
- Quarterly Comparison, with growth indicators and trend analysis

Greg would upload his XLSX or CSV file and request both files in a single message.